The term late result, in async tools for the Claude Messages API, covers a `tool_result` that follows an earlier result of the same call. Most of the 400 errors that apply to tool results in general apply to a late result too. That group includes the errors about `status` values, about combining `status` with `is_error`, and about the `content` of failed results. Late results also have errors of their own, such as `was sent after the call ended`.